Riders using a bike-share app complain that its Claude-powered help chat sometimes answers a different question from the one they asked. The developer needs to know whether the bot misread the rider or understood and then replied poorly.

Two separate metrics for a Claude customer support agent cover these cases. Query comprehension accuracy checks the reading: review a sample of conversations and judge whether Claude correctly interpreted the customer's intent, the critical next steps and what a successful resolution looks like. The target is 95 percent or higher. Response relevance checks the reply: rate how well each response addresses the customer's specific question or issue, with a target of 90 percent or above. Rating every bike-share transcript by hand would be slow, so relevance is scored at scale with LLM-based grading, in which a language model assigns the ratings.